**How do I match a Claude Code `user_prompt` OTel event to its entry in the saved session transcript? Some events have no ID to match on.**

Use `message.uuid`. On `claude_code.user_prompt` it is the UUID of the resulting user message as persisted in the transcript, the `~/.claude/projects/*/*.jsonl` files. Command dispatches omit it, because a command can produce zero messages or many.

Prompts taken from the queue during a turn (`delivery.mode` set to `mid_turn`) match differently. Look for the value in `attachment.source_uuid` on the transcript's `queued_command` attachment entries, and expect that some `mid_turn` events have no such entry. The transcript format is internal to Claude Code and changes between versions, so treat these joins as version-specific.